**How do I point a plugins request at a sibling organization, and where do I find the identifier? Can uploads be redirected the same way?**

For reads on the Claude Enterprise Plugins API, add the `organization_id` query parameter, which every `GET` endpoint accepts:

```
GET /v1/organizations/plugins?organization_id={organization_id}
```

The value is the organization UUID shown in claude.ai's settings. The `org_`-prefixed form of the ID works as well. To read another organization linked under the same parent, the key must have `read:org_audit` or `read:compliance_org_data` and be created for all linked organizations, and the target must have access to the API.

Uploads cannot be redirected. Writes do not accept `organization_id`, and a `write:plugins` key acts only on the organization it was created in.